**Deduplicating passages in a search result sent to Claude**

Passage deduplication applies when a single search result, given to a model through the Claude API, prints the same passage more than once because it contains one list per sub-query. The deduplicated form prints each passage a single time and tags it with the queries that returned it. The label that the model uses to cite the passage is kept. This lowers input tokens, and it can be skipped when repeats make up a small share of them.